A physics researcher named Oskar does all his work on an Ubuntu workstation. A colleague has Debian on an ARM machine, and a third lab member uses a different distribution. All three would like Claude as an installed app instead of a browser tab.

Claude Desktop for Linux is in beta and supports Ubuntu and Debian, on both the x64 and arm64 processor architectures. Oskar's Ubuntu workstation qualifies provided it is x64 or arm64, and the colleague's Debian machine qualifies if it is arm64.

The third lab member's distribution is outside the supported pair. Anthropic says support for additional distributions is coming in the future. Setup guides, troubleshooting, and system requirements are in the Help Center.